**`RateLimitException`, `RateLimitError` and their spend-limit subclasses**

`RateLimitException` in the Anthropic Java and PHP SDKs handles a 429 from the Claude API, and it also catches its subclass `EnforcedSpendLimitReachedException`. Ruby's `RateLimitError` likewise catches `EnforcedSpendLimitReachedError`. Each Claude API error code (a value naming one specific cause) gets a class of its own: `com.anthropic.models.EnforcedSpendLimitReachedException` in Java, `Anthropic\EnforcedSpendLimitReachedException` in PHP, and `Anthropic::EnforcedSpendLimitReachedError` in Ruby. Because a class catches its subclasses, list the narrower one first.

```java
try {
    // call the Claude API
} catch (com.anthropic.models.EnforcedSpendLimitReachedException e) {
    // spend cap
} catch (com.anthropic.errors.RateLimitException e) {
    // other 429s
}
```